**Where a long pasted passage is saved on disk**

Pasting a long block of text into a message leaves a copy of that text on the device when the session is a task, or a chat in which Claude can run commands. Claude Desktop on third-party (3P) does this from version 20.12914.0 onward. The copy sits beside the session's attachments, in the `uploads/` folder of its working directory.